Why does it keep asking questions? A developer at a regional theater, whose rehearsal-notes tool calls the Claude API, started `/claude-api cost-optimize` expecting a single pass, and instead has been asked how she checks output quality and whether she approves a paid run.

The questions are intended. Unlike the prompt audit (the `prompt-audit` subcommand, which reviews prompts, skills and tool descriptions), the cost workflow is interactive by design and is not expected to finish in one shot. It turns to the developer in two cases rather than assuming.

One is missing context for a lever, meaning a way to reduce cost: for instance, no eval exists and the workflow needs to know what outcome check she can provide. The other is a step that would spend real money, such as a baseline run, whose expected cost is stated for her approval before it starts.